SEP-3415, the Model Context Protocol (MCP) Events extension created 2026-10-05, defines no bindings for specific message queue systems such as SQS, MQTT, Kafka or Pub/Sub. For high-availability delivery through a queue, the approach is to deploy an MCP proxy. The proxy receives events by poll, push or webhook and writes them to the organization's queue infrastructure, and the client reads from the queue with that queue's native client. This keeps the protocol transport-agnostic while allowing any intermediary.